**Claude Code closed after a "no"**

On her first morning at a game studio, Mei started Claude Code and saw a security dialog listing an org-wide hook she didn't recognize. She declined, planning to carry on without it, and the session ended.

The studio signs developers in through a Claude apps gateway, whose managed policies deliver Claude Code settings over the network. Before applying settings such as `hooks`, shell-execution settings like `apiKeyHelper` and `statusLine`, or proxy and base-URL variables, Claude Code shows each developer an approval dialog.

Declining doesn't let the session continue without the policy. If a developer declines, Claude Code exits that session rather than applying the policy. Mei's practical next step is to ask the gateway administrator what the hook does, start a new interactive session, and approve the settings when the dialog appears.